# How to migrate a Claude Code command hook to a prompt-based hook

The plugin-dev toolkit in the GitHub repository anthropics/claude-plugins-official includes a hook-development skill, and that skill has a migration guide for moving from basic to advanced hooks. A command hook (`"type": "command"`) runs a command such as a bash script, while a prompt-based hook (`"type": "prompt"`) states its criteria in natural language for an LLM to evaluate.

**Before starting.** Pick a single hook. The guide's first tip is "Start with one hook", and it warns against migrating everything at once.

**Work through the seven checklist steps.**

1. Identify the validation logic in the command hook.
2. Convert hard-coded patterns to natural language criteria.
3. Test with edge cases that the old hook missed.
4. Verify that the LLM understands the intent.
5. Set an appropriate timeout, which the guide puts at usually 15-30 seconds for prompt hooks.
6. Document the new hook in the README.
7. Remove or archive the old script files.

**Test old cases as well as new ones.** Step 3 covers inputs that slipped past the script. A separate tip covers the opposite risk: test thoroughly to verify that the prompt hook catches what the command hook caught.

**Improve while converting.** The guide recommends using the migration as an opportunity to enhance the validation.

**Finish the paperwork.** For step 6, the guide advises explaining in the README why the prompt hook is better. For step 7, the checklist allows either removal or archiving, and the tips recommend archiving old scripts in case their logic needs to be referenced later.